# Design note: planning Code and SSH settings for a Claude Desktop rollout

This note records the managed settings that an administrator weighed for developers who use Claude Code through Claude Desktop, locally and on SSH hosts.

## Code Mode and the sandbox

To allow Code Mode where the sandbox is required, the rollout sets `codeModeWithSandboxEnabled`. The boolean key first shipped in v19.39161.1 (2026-12-17, also covering 19.39161.0). Its JSON form for non-MDM or Bootstrap configuration is:

```json
{
  "codeSurface": {
    "codeModeWithSandboxEnabled": true
  }
}
```

## Prompts for outside reads

The plan does not count on a prompt for every shell command that may read beyond the session's folders. Version 19.39161.1 changed `blockReadsOutsideWorkingDirectories`: in Auto mode on Anthropic's API, Claude Code no longer asks about those commands, and the decision went to Auto mode's safety check.

## Programs on SSH hosts

For third-party deployments only, v19.39161.1 loosened `sshHostProgramsPreinstalled`. If a host lacks the exact versions, Claude falls back to older copies in the folder that the administrator fills. A Claude Code copy qualifies when it is at most ten versions older and no older than 2.1.347. An SSH helper qualifies when it comes from the December 15, 2026 release or later.

## Beta status

The SSH settings in the plan are no longer beta. Version 19.28495.1 (2026-12-15) removed that label, with defaults unchanged, from `sshHostAllowlist`, `sshConfigs`, `sshClientPath`, `sshTransport`, `sshHostSandboxUnavailable`, `remoteFileDownloads`, and `sshHostProgramsPreinstalled`. It did the same for `artifactsEnabled`, `artifactsDesignEnabled`, `artifactsSlidesEnabled`, `artifactsDesignSystemsEnabled`, and `artifactsDesignSystemPlugins`.